**Worked example: three OAuth errors in one Zoom Team Chat app**

Suppose a developer is building an app on the Zoom Team Chat API and meets three errors over the life of the project. Each is resolved here with the advice in the Team Chat OAuth troubleshooting guide of the Zoom plugin, a partner-built Claude plugin in Anthropic's knowledge-work-plugins repository.

**On the first login attempt**, the app reports "Invalid redirect". The developer compares the redirect URL that the app sends during the token exchange with the value set in the Zoom Marketplace, because the guide requires an exact match between them. The two differ, so the developer makes them identical. The guide also says to keep the endpoint split correct, so the developer confirms that authorization goes to `https://zoom.us/oauth/authorize` and that the token exchange goes to `https://zoom.us/oauth/token`.

**After a new feature is added**, a call returns "Invalid access token, does not contain scopes". A scope is a permission carried by a token. The developer adds the missing scope in the Marketplace and has the user re-authorize, a step the guide calls for whenever scopes change. One more check remains on the guide's list for this error, which is confirming that the token sent with Team Chat API calls is the user token.

**Later still**, the access token expires. The guide's first move is to refresh it with the refresh token, so the app does that. Had the refresh failed, the guide's reading would be that the user probably has to reauthorize.